The interception CA (certificate authority) of Claude Code's self-hosted Agent Proxy is a single PEM file, named by the required variable `SELF_HOSTED_AGENT_PROXY_CA_FILE`. The file contains a CA certificate together with its RSA private key, which is unencrypted and at least 2048 bits long. The certificate has three requirements: it must be a CA, marked `basicConstraints=critical,CA:TRUE`, it must allow certificate signing, and it must carry a subject key identifier.